**Getting the full set of approved scopes back in Claude sign-in**

Narrowing a refresh isn't permanent in the sign-in with Claude beta. An app that asked for fewer scopes on one refresh can later recover everything the person approved, as long as those scopes are still on for the app. To do so, it omits the `scope` parameter from the refresh request. To narrow instead, it sends `scope` with a smaller list drawn only from what the person approved.